A treasury analyst who already works in the Tres Finance web interface expects to pick his exchange from a tidy menu, and he asks how the choice will look inside Claude Code. The tres-wallets-upload skill, from the TRES Finance plugin, specifies the presentation in step EX-1 of its exchange flow.

After fetching the validated exchanges, meaning the live list of exchanges that Tres supports, Claude is told to sort them A-Z by `displayName`. The sorted list is then offered as a native `<select>` dropdown, either using `ask_user_input_v0` or inline in a `show_widget` form. The layout is meant to mirror the Tres UI, with a "Connection Guidelines ↗" link placed alongside the label. The analyst should therefore find his exchange in alphabetical order, under its display name, with the guidelines link beside the dropdown's label.